Some engineers at a game studio run an old Claude Code install, and a few run builds newer than the IT group has tested. Tobias, who runs IT, has been sending reminder emails asking everyone to stay within the approved range.

Two Claude Code settings enforce that range at launch. With `requiredMinimumVersion`, Claude Code refuses to start on a version older than the organization requires. With `requiredMaximumVersion`, it refuses to start on a version newer than the organization allows. Setting both gives Tobias a floor and a ceiling.

Both keys can be set only in managed settings, meaning the settings the organization deploys. Tobias can't place them in the studio's shared `.claude/settings.json` or ask people to add them to their own `~/.claude/settings.json`.